Nothing is broken in a municipal pothole-report triage tool. It calls Claude Opus 4.6 on Amazon Bedrock through an Anthropic SDK, and its maintainer is about to hand the project to another department, which will reinstall it on its own servers. The install script asks for the SDK with no version attached.

That script carries a risk. The newest Anthropic SDK sends API version `2026-10-21` by default, including through Bedrock, and Claude models numbered 4.6 or lower don't support that version on Bedrock. A fresh unpinned install could pick up the newer release, and requests could then return 400 errors.

Before the handover, the maintainer should note the SDK version running today, keep the tool on it, and write that version into the place where the SDK gets installed. Pinning at the install step is what stops a later install from upgrading it.